# Three wrong assumptions about Claude Code cross-session messaging

Cross-session messaging lets Claude send text from one of your Claude Code sessions to another with its `SendMessage` tool. It needs v2.1.224 or later on macOS, Linux and WSL 2, or v2.1.234 or later on native Windows. Each assumption below leads to the wrong action.

**"I quit Claude Code, so the token I uploaded by accident is dead."**

`CLAUDE_CODE_MESSAGING_TOKEN` is the token that Claude Code exports for a session's inbox socket, the place where same-machine messages arrive. It can still work after you exit, since sessions are able to continue in the background. Revoking a token that you pasted or uploaded somewhere takes a restart of the computer that Claude Code runs on.

**"The repository's settings file has the last word on cross-machine approval."**

The setting in question is `isolatePeerMachines`, which requires your explicit approval before Claude's message reaches a session beyond this machine:

```json
{
  "isolatePeerMachines": true
}
```

A checked-in `.claude/settings.json` works in one direction only. It can turn the approval requirement on and can't turn it off. A `true` in that file can still be overridden by the `--settings` flag or by another settings source with higher precedence.

**"My two sessions stopped replying to each other, so messaging is broken."**

An exchange between sessions can pause or stop after many replies while messaging remains on. If `/list-agents` (or `/peers`) still works, the session has the feature. Type a prompt in the sending session, and the exchange resumes.